**Q: I'm trying to upload my first Claude skill and got "Invalid frontmatter." I don't even know what that means. Where do I look?**

Look at the YAML block that holds your skill's `name` and `description`; that block is the frontmatter. Anthropic's "The Complete Guide to Building Skills for Claude" says the upload error "Invalid frontmatter" is caused by a YAML formatting issue. It shows two common mistakes, missing `---` delimiters and unclosed quotes, alongside a correct version:

```yaml
# Wrong - missing delimiters
name: my-skill
description: Does things

# Wrong - unclosed quotes
name: my-skill
description: "Does things

# Correct
---
name: my-skill
description: Does things
---
```

Check that a `---` line sits both above and below your fields, and that any quotation mark you open is closed.